**TRES Finance Plugin**

The TRES Finance Plugin is a plugin listed in the Claude plugin marketplace. Its listing describes it as "the first official TRES Finance plugin for Claude Code," and names three areas that it covers: blockchain accounting workflows, ledger management and transaction analysis. The description of it as the first official plugin is the listing's own claim.